A school district wants a live view of its Sunday-evening job that drafts next week's cafeteria menus on Claude Managed Agents. The developer has been guessing which session belongs to the job by comparing creation times.

Webhooks give an exact chain for scheduled runs. Store `data.deployment_run_id` when `deployment_run.started` arrives. The `deployment_run.succeeded` event carries the same ID and means the run created its session, not that the menus are finished. Fetch the deployment run to get its `session_id`, then subscribe to the session events to follow the work.

```python
# Python SDK; event comes from client.beta.webhooks.unwrap()
data = event.data
match data.type:
    case "deployment_run.started":
        record_run(data.deployment_run_id)          # your own function
    case "deployment_run.succeeded":
        follow_run_session(data.deployment_run_id)  # your own function
```

Manual runs emit no `deployment_run.*` events, and deliveries may arrive out of order.